**Q: My team has used Asana for a long time and our workflows are settled. I assumed the Asana connector for Claude is meant to replace how we work in the Asana workspace. Is that right?**

No, that is not how it is presented. According to its Claude marketplace listing, the Asana connector complements an Asana workspace, and it is meant to run alongside a team's existing workflows. The listing says it brings 30+ tools for work management. It also describes the purpose as coordinating work across teams while "connecting AI insights to real deliverables." These are the listing's own claims about the connector, and they describe an addition to the Asana setup your team already has.